**Welcome note for a new engineer: your own login to our self-hosted Claude Managed Agents server**

You won't need the shared server API key to work here. Our server accepts tokens from our OpenID Connect identity provider, so you can use the `ant` CLI under your own identity. This arrangement is called terminal login, and it has four steps. Our administrator already did the first two by registering an application in the identity provider and adding it to the server's issuer entry, the settings block that describes the provider. The remaining two steps are yours.

First, change to the top of the extracted archive and log in:

```bash
./cma-server-admin login https://cma.example.com
```

Adding `-h` to that `login` command prints its flags if you want to see what else it accepts.

Second, pick one terminal that you will keep for this server, and set the variable there to exactly the URL you just logged in to:

```bash
export ANTHROPIC_BASE_URL=https://cma.example.com
```

The setting doesn't carry over, so type the same line whenever you open a new terminal for the server. Without it, `ant` can send requests and their secrets to `api.anthropic.com`. Run Claude Code and `docker compose` somewhere else, because both read this variable.

Day to day, what you type depends on the command. `ant beta:worker` commands reach our server as long as the variable is set. For other `ant` commands, add `--profile cma-server` to use the profile that your login wrote. If Claude Code is also on your machine, keep a different profile as the default.